The Claude Desktop Linux beta, which Anthropic announced on June 30, 2026, largely matches the app on other operating systems. According to Anthropic, chat, Claude Cowork, and Claude Code work on Linux as they do on macOS and Windows, with two exceptions: Computer Use and dictation. The beta covers Ubuntu and Debian on x64 and arm64.